Consensus is a plugin in the Claude marketplace, listed at claude.com/marketplace/plugins/consensus. It provides the Consensus MCP server, and its listing describes that server as offering AI-powered search across peer-reviewed scientific research papers. The body of material being searched is scientific literature that has gone through peer review. The listing page includes an "Add to Claude" link.